# Breakout Rooms in the Zoom Windows Meeting SDK: A Callback-Driven Workflow

The partner-built Zoom plugin in the GitHub repository anthropics/knowledge-work-plugins includes a meeting-sdk skill, and that skill contains a breakout rooms example for the Zoom Windows Meeting SDK. The example closes with a complete workflow written in C++ and states that it is based on Zoom Windows Meeting SDK v6.7.2.26830.

Breakout rooms, abbreviated "BO" in the SDK's interface names, are controlled through roles: Data, Admin, Creator, Assistant and Attendee. An application learns which roles it holds through callbacks, each of which delivers an interface pointer such as `IBOCreator*` or `IBOAttendee*`. The workflow therefore begins by listening. Its `OnInMeeting()` handler sets up the breakout room listener before anything else and then waits for the role callbacks:

```cpp
void OnInMeeting() {
    // Set up listener first
    SetupBreakoutRoomListener();
    
    // Wait for role callbacks...
}
```

What follows depends on the role received. The host side proceeds through five numbered steps. It configures options, creates the rooms, waits for the `onCreateBOResponse` callback, assigns users, and finally starts the rooms.

The participant side is much shorter. Once the Attendee role arrives, a single call moves the participant into the room they were assigned:

```cpp
void OnAttendeeRoleReceived(IBOAttendee* attendee) {
    // As a participant, join your assigned room
    JoinMyBreakoutRoom(attendee);
}
```

`JoinMyBreakoutRoom` is a function from the same guide. It reports an error if the attendee pointer is null, reads the assigned room's name with `GetBoName()`, and enters the room with `JoinBo()`.